**Replacing a "please don't edit" note**

Pinned in every Slack channel at a solar installation firm is a note: "Please don't edit Claude's settings by hand, our deploy script manages them." Crew leads overlook it, and the developer keeps finding her scripted values overwritten.

The script uses the Claude Tag API, a beta API for Claude Enterprise organizations that configures Claude Tag (Claude working as a teammate in Slack). The overwriting happens because the later change wins. A person who edits a setting in claude.ai or Slack after the script runs overrides what the API stored.

Claude Tag read-only mode is the feature meant for this problem, and it does what the pinned note can't: it stops most manual changes to Claude Tag settings. It stops most of them, not all. She should still expect an occasional manual change, and she can audit the settings through the same API to see what applies.